An MCP (Model Context Protocol) server or client that wants to show support for event subscriptions adds one entry to the `extensions` field of its capabilities. The entry's value holds the extension's settings, and its key is `io.modelcontextprotocol/events`. This mechanism is called Extension Negotiation, and SEP-3415, the Final proposal for the Events extension created on 2026-10-05, uses it for protocol revision `2026-07-28` onward.

```jsonc
"capabilities": {
  "extensions": {
    "io.modelcontextprotocol/events": { "listChanged": true }
  }
}
```

That example is the server's form; a client declares an empty object.